**Q: If I evict user photos in batches rather than one at a time, have I solved the thinking-loss problem on Claude Fable 5.2?**

You have made it rarer, not solved it. Claude Fable 5.2 has preserved thinking on the Claude API, meaning each `thinking` block is checked against the messages before it, and stripping an image from a user turn changes those messages. Batching is still the right design when a client-side cap is unavoidable. Make the stripped set a deterministic function of the append-only history, and strip down to the cap minus a headroom. The cap is then crossed once every N images instead of on every request. Each crossing remains an edit that loses the reasoning after it. Downscaling at ingestion, so that every image can stay, is the only approach that loses nothing.